A developer building a plain chat app with no tools cannot lean on the Anthropic Python SDK's automatic compaction setting and writes the summarize-and-replace logic in the chat loop, following the same principles. A developer building a tool-calling agent gets that behavior automatically. The dividing line, stated in the Claude Cookbook published November 24, 2025, is `tool_runner`: the `compaction_control` parameter (SDK 0.74.1 and up) operates with it for agentic workflows with tools. Anyone using Opus 4.6 has a further option, since that cookbook recommends server-side compaction for that model.